**How `ANTHROPIC_AUTH_TOKEN`, `auth_token` and federation variables are classified**

`ANTHROPIC_AUTH_TOKEN` (an environment variable) and `auth_token` (a provider block argument) both pass a token to the Anthropic Terraform provider. For the question of which resources it can manage on the Claude API, such a token counts as the credential that it came from. A token that came from a login, for example, follows the rules for logins. A token obtained through the federation environment variables counts as a federation profile and follows those rules.